Claude Code artifacts, the live web pages that Claude Code builds from a session, come with controls for administrators. As Anthropic described the beta on June 18, 2026, admins manage access in two ways: with an organization toggle and with role-based scoping. They also set retention policies for artifacts, and they get visibility into artifacts through the Compliance API.